Elena is a database administrator writing instructions so an agent can prepare schema changes for her company's systems. Her draft opens with three paragraphs on what a migration is and why teams use them, and only near the end mentions the in-house naming rules.

She is writing an Agent Skill, a `SKILL.md` file an agent loads when the skill activates, and the emphasis is backwards. A skill should concentrate on what the agent wouldn't know without it: project-specific conventions, domain-specific procedures, non-obvious edge cases, and the particular tools or APIs to use. It doesn't need to cover general knowledge such as what a database migration does, how HTTP works or what a PDF is. Elena can delete the introductory paragraphs and build the skill around her naming rules, her team's procedure, its odd cases and the tool it uses.